Quality engineer Fatima reviews code produced with an AI assistant, and the checks that come with it often cover only the case where everything goes right. She wants developers to spell out how thoroughly the work must be proven.

The testing requirements in the sample REST API prompt for Claude Code, from Anthropic's guide "Scaling agentic coding across your organization", give her wording to borrow. The prompt asks for unit tests for all service functions and integration tests for all API endpoints. It wants test data factories for consistent test setup, both positive and negative test cases, and authentication and authorization scenarios. It also sets a floor: a minimum of 90% code coverage. The sample's tech stack names Jest with supertest for API testing.

Asking for negative cases addresses Fatima's complaint directly, and the 90% figure gives her a threshold she can measure at review.